No token to create, no secret to store and nothing to rotate: that is what a developer gets when a Claude Managed Agents agent calls an OAuth-protected MCP server as itself instead of borrowing the developer's identity. The capability belongs to agent identity in Managed Agents and follows an IETF draft specification named `draft-carleton-workload-authz-grant`. Anthropic offers it in beta on the Claude API, available by request, under the name workload authorization grants, abbreviated WAG.